**Per-action config overrides for the Claude API browser toolset**

Config overrides for the Claude API's beta browser toolset are defined action by action, with a separate object type for individual actions in the beta Messages reference. Overrides for `get_page_text`, which returns a page's visible text, use `BetaBrowserGetPageTextConfig`. For `form_input`, which sets a form element's value, the type is `BetaBrowserFormInputConfig`. The element search action `find` has `BetaBrowserFindConfig`.